Keeping state between Claude API requests that run code is done by reusing the container. Files created during an earlier request remain available to a later one, and Python variables carry over as well if the application uses programmatic tool calling (where Claude's script calls tools from inside the container). To get this continuity with the code execution tool, read `container.id` from an earlier response and pass that ID along with the requests that follow.